**What should I see once Claude Code is connected to Claude Platform on AWS?**

*First time doing this. I exported the variables my admin sent me. How can I tell that it worked?*

Launch Claude Code from the same terminal:

```bash
claude
```

Look at the startup banner first. It displays `Claude Platform on AWS` when that provider is active.

Then type `/status` for the details. The line labeled `API provider` should read `Claude Platform on AWS`, and the output also lists your `Workspace ID` and the `AWS region`. A further entry, `Claude Platform on AWS base URL`, is included if you set an override through `ANTHROPIC_AWS_BASE_URL`. If you never overrode the URL, you don't need to find that entry.